Two minutes of waiting, with default settings, precede the swap from a new self-hosted Claude Managed Agents release to the old one on Docker Compose. During that time idle sandboxes write out their memory store files. Afterward the operator runs `docker compose stop sandbox` followed by `docker compose down` in the new release's directory, moves to the old release's directory, and runs `docker compose up --build -d`, which waits for the server to be ready. For a customized stack, the waiting time is 1 minute plus the new `.env` file's `CMA_SANDBOX_MAX_IDLE`.